The process-optimization skill belongs to the Operations plugin in Anthropic's GitHub repository anthropics/knowledge-work-plugins, where it is defined in the file `operations/skills/process-optimization/SKILL.md`. Its stated job is to "Analyze existing processes and recommend improvements." The Operations plugin is a business operations plugin designed primarily for Cowork, Anthropic's agentic desktop application, and it also works in Claude Code.